Raj usually lives in the terminal, but a teammate suggested adding a flag to his Claude Code command line. He tried `--desktop`, and the command stopped with a short refusal:

```
--desktop requires signing in with a Claude account
```

He checked the spelling twice and found nothing wrong, because the flag was valid. What Claude Code objected to was his sign-in. The `--desktop` flag has a condition attached: the person using it must be signed in with a Claude account, and Raj was not.

To get past the message, Raj signs in to Claude Code with a Claude account and then runs his command with `--desktop` again. Anyone on his team who copies the same command needs to meet that condition too, since Claude Code shows this error when the flag is used without a Claude account sign-in.